Outbound traffic from a university library's catalogue assistant goes through the campus proxy, and its configuration module annotates the proxy and transport settings with types borrowed from the Claude client package. After the upgrade to version 1.x of the `anthropic` Python SDK, those names can't be found.

The SDK's HTTP layer moved to `httpx2`, the maintained fork of `httpx`, and these types now come from there:

| Removed in 1.x | Use instead |
|---|---|
| `anthropic.Transport` | `httpx2.BaseTransport` |
| `anthropic._types.AsyncTransport` | `httpx2.AsyncBaseTransport` |
| `anthropic.ProxiesTypes` | `httpx2.Proxy` |
| `anthropic._types.ProxiesDict` | `httpx2.Proxy` |

```python
import httpx2

def load_settings(transport: httpx2.BaseTransport, proxy: httpx2.Proxy): ...
```

This is a breaking change handled as a rename: the imports and every reference to the old names get replaced, including any that reached into the private `_types` module.